After copying request settings from an older internal script, a developer at a subtitle-timing service finds that a studio's record no longer shows whether Anthropic accepted the studio. The ID is correct and the call fetches a single record.

The copied settings are the place to look. On the Claude API, an end customer's approval for zero data retention (ZDR) is read from their user profile, at `programs.efs.features.data_retention_exemption.status`. Some betas whose names begin with `user-profiles-` leave that status out of the response, so the request should send none of them. A plain retrieve in the Python SDK does the job:

```python
client = anthropic.Anthropic()

profile = client.user_profiles.retrieve(profile_id)

print(profile.programs)
```

Until the response shows `active`, the studio's requests stay in the workspace with 30-day retention, because a missing status doesn't permit a move to the workspace with ZDR.